**Do not filter the content of a paused turn**

Cleanup code that strips unanswered tool calls from conversation history should leave a paused Claude Messages API turn alone. When a server-tool loop stops at its iteration limit with `pause_turn` and Resumable Messages (beta) is off, the whole `content` array returns as an `assistant` message, even a server tool call that lacks a result block. That call is a `server_tool_use` block. To preserve the turn's files, the continuation also carries the ID of the response's `container`, if there is one.